**Q: I finished AI Fluency: Framework and Foundations already, so I'm planning to skip the whole 4D lesson in the creative course. No loss, right?**

Skipping the entire lesson would cost you something. In Claude Academy's AI Fluency for Creative Work course, the video in "The 4D Framework" lesson will be familiar to anyone who took AI Fluency: Framework and Foundations, and you are welcome to skim it. The exercise is another matter, because it is new and specific to creative practice. Doing it is recommended even if you skip the video altogether, since the lessons that follow build directly on it.